**Q: Can I hardcode the Claude Tag signing key in our gateway's config to skip the network fetch?**

Don't pin a single key. The keys that sign Claude Tag identity tokens for Federated agent access rotate. In a verifier that you run yourself, select the key by the token's `kid` header, which identifies the signing key. When you see a `kid` that you don't know, refetch the JSON Web Key Set (JWKS) from `https://identity.anthropic.com/agents/jwks.json` before you reject the token. Most JWKS libraries do this by default, so you may not need custom code. This advice applies to self-run verifiers; AWS and Google Cloud manage their own key caches.